A biotech analyst saw a colleague's software-sector deal slide full of recognizable logos and asks whether his own early-stage coverage list will look the same.

Probably not. S&P Global's funding-digest skill draws brand logos first from the `simple-icons` npm package, and it estimates that the package covers about 43% of typical deal flow companies. The coverage is uneven. The skill describes it as strong for major tech brands such as Stripe, Anthropic, Databricks, Snowflake, Discord, Shopify, SpaceX, Mistral AI and Hugging Face. It is weaker for niche fintech, biotech or early-stage companies.

His list falls into two of those weaker groups, so he should expect more companies without a brand icon. For those, the skill's second tier generates a gray circle with the company's initial in white, using `sharp`, and that tier covers every company.